**Why a scanned Claude Enterprise plugin can have an empty verdict**

A script that branches on plugin scan verdicts must handle a missing one. While a scan runs, or when no result can be reported for it, the Claude Enterprise Plugins API supplies no verdict; those states appear as `processing` and `errored` in `content_scan.status`. Only the state `completed` brings a value. Nothing found reads `pass`, a blocking finding reads `fail`, a finished scan lacking a verdict reads `unknown`, and the remaining value is `warn`. The field carrying these four values, or `null` in the other two states, is `content_scan.assessment`.